**`next` for changing and retrying tool calls**

`next` is the function a Claude Code mod's `tool.call` hook calls to pass a tool call along to the permission check and the tool. Passing it changed arguments alters the call. Calling `next(e)` a second time retries the call: a hook that finds `isError` on the first result can run the tool again and return the second result.

```javascript
on('tool.call', { tool: 'Bash' }, async ($, e, next) => {
  const first = await next(e)
  if (first.isError) return next(e)
  return first
})
```